# A letter to a new teammate on handling Claude's tool calls

Welcome to the project. Before you touch the agent code, here is what tends to surprise people about tool use on the Claude API.

One response can ask for more than one tool. This is called parallel tool use, and it needs no setting: it is the default. The response ends with a `stop_reason` of `tool_use`, and the assistant turn may hold several `tool_use` blocks, each one a request to run a tool. An application that can't accept this can disable it, but ours accepts it, so never write code that reads only the first block.

The word "parallel" describes how the requests arrive. It doesn't dictate how we execute them. The API prescribes no order, so we may start every call at once, work through them as listed, or combine both approaches. The computer use tool and the browser use tool are the exception: a batch of their calls has to run in order.

Our reply has a fixed shape regardless of the schedule we chose. It is one user message with a `tool_result` block for every `tool_use` block, and each result names its call through `tool_use_id`. Three calls produce three results in one message, never three messages.

You may not need to write any of this. The SDK's Tool Runner processes responses that contain multiple tool calls and formats the results itself, and it is the recommended choice for most applications. We write the handling by hand only in services where we need direct control over how calls run, such as custom batching, a particular ordering, or our own error handling.